**The orchestrator tool rule in `scripts/lint-tool-scope.py`**

`scripts/lint-tool-scope.py` is a lint script in Anthropic's `claude-for-legal` repository that checks the managed-agent cookbooks. The repository's `CLAUDE.md` says it enforces two rules, and the first concerns the orchestrator, the agent defined in a cookbook's `agent.yaml`. The orchestrator gets local-only tools: `read`, `grep`, `glob` and `agent_toolset`. MCP tools and write tools belong to specific subagent leaves, the agents defined in `subagents/*.yaml`. Contributors run the script before opening a pull request:

```bash
python3 scripts/lint-tool-scope.py
```